Five minutes per state is the ceiling in the state Medicaid policy crawl, and a maze-like site earns only its index URL plus a note. When manuals sit behind login or registration, the state is not attempted; it is marked "login-gated" and the loop continues. PDF downloads are left out of the loop entirely and handed to `fetch-reference.js`, to run after the state configs exist. The three restrictions are stated in `state-policy/CRAWL.md` of the fraud-detection skill in Anthropic's healthcare plugin.